Tomasz is a freelance developer who keeps a tidy laptop. Before adding a database helper to Claude, he wants to know which pieces would run on his own machine and which would reach out to an address on the internet.

For the Databases on AWS plugin in the Claude marketplace, the "What's included" part of the listing answers this component by component:

- Aurora Dsql runs on the user's computer.
- Cloudwatch runs on the user's computer.
- Awsknowledge connects to `knowledge-mcp.global.api.aws`.

Two of these three components are therefore local, and the third is the one for which the listing names a remote address. Tomasz can write down Aurora Dsql and Cloudwatch as things that will run on his laptop, and `knowledge-mcp.global.api.aws` as the host that Awsknowledge connects to.